**Why does my resumed text block start from the beginning again?**

*After resuming with Resumable Messages, the text block includes paragraphs I already saw before the pause. Did Claude restart?*

It didn't. In the Resumable Messages beta on the Claude API, the block that was interrupted is delivered whole in the resuming response: the output from before the pause followed by the new output. Use that whole block, and don't attach the earlier partial text to it.

A `stop_reason` of `end_turn` tells you the turn is finished. The final assistant turn is made of the complete blocks from all the responses, for instance the `thinking` block from response 1 and the `text` block from response 2.